**Finding out what srt did with locked directories in a Windows profile**

A real Windows profile contains directories its user cannot modify: some belong to another owner (the Windows Installer cache is one), and some deny reading even to their owner. Anthropic Sandbox Runtime (srt), in its alpha Windows support, completes the profile read grant despite them and does not count it as failed or incomplete. Their handling is reported in the grant's result and on the command line. It can also be read from `getWindowsProfileReadStatus()` or with this command:

```
srt-win profile status
```